**My customer is signed in to the Claude Console. Why does the enrollment link ask them to log in?**

*They think our link is broken. Another customer has no Anthropic account at all.*

The link is working. An enrollment link opens Anthropic's Verification Portal at `portal.anthropic.com`, and the portal maintains a login session of its own, apart from the Claude Console and claude.ai. Your first customer logs in there with their Anthropic account.

The second customer isn't blocked: anyone without an account for the Claude Console or claude.ai creates one during this step. A person who belongs to several organizations also chooses which one to link to the user profile.